**Q: Checking my reading of the sample auth tests in Anthropic's guide: an unknown email and a wrong password are supposed to produce the same login error, yes?**

Yes. In the sample authentication tests from Anthropic's guide "Scaling agentic coding across your organization", both failed-login cases expect `AuthenticationError` with a message containing "Invalid credentials". The unknown-email test looks like this:

```python
with patch.object(auth_system.db, 'get_user_by_email', return_value=None):
    with pytest.raises(AuthenticationError) as exc_info:
        auth_system.login("nonexistent@example.com", "any_password")
    assert "Invalid credentials" in str(exc_info.value)
```

The wrong-password test patches `_verify_password` to return `False` and makes the same assertion. Invalid registration input is handled with a different exception, `ValidationError`, and its messages are specific: a bad email format expects "Invalid email format", and a weak password expects "Password must be at least 8 characters".